Binary quantization in Voyage AI embeddings, requested on supported models with `output_dtype` set to `binary` or `ubinary`, maps each value to one bit. Positive values become 1, and values less than or equal to zero become 0. Groups of eight bits are packed into one integer, leftmost bit most significant. The values -0.03955078, 0.006214142, -0.07446289, -0.039001465, 0.0046463013, 0.00030612946, -0.08496094, and 0.03994751 give 01001101. `ubinary` represents that sequence as 77, while `binary` applies the offset binary method and gives -51 (77 - 128 = -51).